Missing a key competitor of a drug is treated as a worse outcome than listing too many, so a competitor search built on that principle aims to be exhaustive. That search is the job of Enumeration, Phase 1 of the asset-comps skill in Anthropic's anthropics/life-sciences repository on GitHub. It gathers every potential competitor for the drug under study, which the skill calls the subject asset. Two conditions trigger it: `progress.json` is absent, or `current_phase == "enumeration"`.